Imagine that Claude produces a file whose name matches one already in a Rust program's working folder. Saving it under that name would overwrite the local copy, because the Anthropic Rust SDK's save step overwrites the path it receives. The way to avoid this is for the program to pick its own destination path and ignore the file's own name. The method with this overwrite behavior is `save_to`, which is chained after the Files API method `download`:

```rust
// `path` is chosen by the application
client.files().download(file_id).await?.save_to(path).await?;
```